**Q: Quickest way to tell which version of our org's Claude plugin people are getting, and what changed?**

Use the row menu. In **Organization settings** of your Claude Team or Enterprise organization, go to the **Inventory** tab of **Plugins & skills** or to the **Plugins** page. Open the menu at the end of the plugin's or skill's row and select **Version history**, which takes you straight to the versions from the table.

The version that members get now is marked **Current**. To see the differences, open another version's menu and select **Compare with current**. You need access to these settings, which Owners and Primary Owners have, as do Enterprise members whose custom role includes viewing or managing the organization's libraries.